`claude_github_integration_created`, `claude_github_integration_deleted` and `claude_github_integration_updated` are activity types in the Compliance API feed served by `GET /v1/compliance/activities`. Their names describe enabling and disabling: the `created` type means a GitHub integration was enabled for the organization, and the `deleted` type means a GitHub integration was disabled for it. The `updated` type means an integration's configuration was updated.